To save time, a developer at a community radio station plans to copy her list of allowed models from a Claude API deployment into a new one on Claude Models on Google Cloud (Anthropic managed). The list governs a playlist-sequencing agent whose low-cost model occasionally asks a more capable one how to proceed.

The copy needs one deletion. The agent uses the advisor tool, in which an executor model consults an advisor model during generation. It is in beta through the Messages API on both platforms, and the two model lists are the same apart from a single entry. The Claude API lists Claude Mythos Preview (`claude-mythos-preview`), and the Google Cloud platform does not.

The other Mythos entries can stay: Claude Mythos 5.2, Claude Mythos 5.1 and Claude Mythos 5 appear for the advisor tool on both platforms.